**Q: My non-interactive `claude -p` job spits out a line with my mod's name and `hooks module not loaded`. Why is it on stderr, and what do I do with it?**

That line means Claude Code refused the mod's hooks module. It goes to stderr because a non-interactive run has no transcript in which to display it.

The useful part is whatever follows `not loaded:`, which is the reason for the refusal. Match that text against Claude Code's refusal messages. For example, `installed plugins that are not managed load no hooks module in this mode (--bare)` means the run was started with `--bare`, and `another plugin of that name loads first` means another enabled plugin holds your mod's name.